**How to write the status update when your KMS goes down**

A company runs applications on the Claude API and gives staff Claude Enterprise, both with customer-managed encryption keys (CMEK). Those keys are held in the company's key management service (KMS). An outage there can stop Anthropic from reaching them, and an internal status update should tell each audience what to expect.

**State the timing first.** Requests that store data under the key might still succeed for up to 1 hour. After that hour they fail until Anthropic can reach the key again. Send the update early, even if nothing has failed yet.

**Give developers the exact error.** On the Messages API, these failures appear as a 503 error with the code `cmek_key_unreachable`, and callers can retry them.

**Tell batch owners the real risk.** The Message Batches API retries affected requests without help from the caller. It continues until the key is available or the batch expires, so a long outage can outlast a batch.

**Name the features staff use.** On Claude Enterprise, the affected requests include messages in chat and in voice mode.

A draft built on these points:

> Our KMS has been unavailable since 09:05. Claude requests that store data under our keys may keep working until about 10:05, then fail until the KMS recovers. Messages API callers will see 503 `cmek_key_unreachable` and can retry. Message Batches are retried automatically, but owners should check whether any batch expires before recovery. Claude Enterprise chat and voice mode messages are affected on the same timeline.

Tie the recovery estimate to the KMS, because failures end when Anthropic can reach the key again.